**`BetaManagedAgentsEventParams::user_custom_tool_result`**

`user_custom_tool_result(id, output)` builds the event that hands a custom tool's output back to a Claude Managed Agents session (beta). Custom tools execute in your client. When an `AgentCustomToolUse` event has an `evaluated_permission` of `Allow`, the Rust program runs the tool named by `call.name` on `call.input`, a `serde_json::Value`, and sends the resulting `String` under the call's ID. `run_custom_tool` below is a function that you write.

```rust
// UserEvent = BetaManagedAgentsEventParams
let output: String = run_custom_tool(&call.name, &call.input);
let result = UserEvent::user_custom_tool_result(&call.id, output);
events.send(EventSendParams::builder().session_id(&session.id).events([result]).build()).await?;
```